Hana bookmarked the MCP Inspector web client with no query string in the address. She is puzzled that the bookmark and plain reloads keep working, given that the backend demands a per-launch session token on its `/api/*` routes.

The browser app looks for that token in three places, in this priority order:

1. `window.__INSPECTOR_API_TOKEN__`, which is injected into `index.html` each time the page loads.
2. A `?MCP_INSPECTOR_API_TOKEN=...` query string, which is the form used in the URL the launcher prints.
3. `sessionStorage`, which acts as a backstop.

The first item explains what Hana sees: the injected value is what keeps a bookmark or a bare-URL reload working. On launch, the printed URL is still the one to open, rather than an address typed from memory.